"Draft a seating chart script for 120 guests," types a wedding planner into a desktop app. The app, written in C#, holds the ID of a running agent session and now needs to pass that sentence along.

In Claude Managed Agents (beta), what a user says to the agent is a user message event. The C# type is `BetaManagedAgentsUserMessageEventParams`, and its `Content` is a list holding a `BetaManagedAgentsTextBlock`. Send it after the session's event stream is open, since the stream carries only later events:

```csharp
using Anthropic.Models.Beta.Sessions.Events;

var events = client.Beta.Sessions.Events;
Task Send(BetaManagedAgentsEventParams e) => events.Send(session.ID, new() { Events = [e] });

using var stream = await events.WithRawResponse.StreamStreaming(session.ID);
await Send(new BetaManagedAgentsUserMessageEventParams
{
    Content = [new BetaManagedAgentsTextBlock { Text = "Draft a seating chart script for 120 guests" }],
});
```

The app then reads the agent's response from `stream.Enumerate()`.